The Managed Agents endpoints `/v1/sessions`, `/v1/agents`, and `/v1/environments` all carry the data handling status of async tools in Claude Managed Agents, a beta feature that keeps the agent active during tool calls. The status has two parts. The feature is not eligible for HIPAA. It is also not eligible for zero data retention (ZDR), except for self-hosted Managed Agents under Legacy ZDR.